An invoice-parsing prototype needs a hosted place for its AI worker to run. The developer wants network access restricted, yet the worker still has to reach package managers and MCP servers. His plan so far is to rent a server and write the firewall rules himself.

A cloud environment in Claude Managed Agents covers this. With the Ruby SDK (the `anthropic` gem), he creates one like so:

```ruby
environment = client.beta.environments.create(
  name: "my-dev-env",
  config: {
    type: "cloud",
    networking: {type: "limited", allow_package_managers: true, allow_mcp_servers: true}
  }
)
puts "Environment ID: #{environment.id}" # env_...
```

The `config` hash sets the type to `"cloud"` and networking to `"limited"`, with both allowances switched on. The returned ID begins with `env_` and is passed as `environment_id:` to `client.beta.sessions.create`. Beyond programmatic provisioning like this, the recommended route is version-controlled files synced with `ant apply`.